**Hi all, odd one. Instead of readable thinking, one of my Claude responses on Amazon Bedrock has a blob of gibberish bytes. I assumed it was corrupted and planned to throw it away. Bad idea?**

It isn't corrupted. Sometimes Claude's thinking is flagged by safety systems, and when that happens the response carries a `redactedContent` field instead of readable thinking text. It appears inside `reasoningContent` as an encrypted byte string, and the message still includes its text part.

You can't read redacted content as a developer, but it remains functional. Pass it back to Claude in future conversations and the context is preserved. Your code should treat `redactedContent` as a valid form of extended thinking output alongside ordinary reasoning text.